Sometimes a Claude API product sends a request that its customer is meant to pay for, and the request can't be billed to that customer. Anthropic's response in that case is to refuse the request, and the charge doesn't move to the product. This rule is part of linked billing, the beta announced November 17, 2026 that lets products charge usage to a customer's Claude Platform organization.